`/regulatory-legal:policy-redraft`, a skill in Anthropic's claude-for-legal repository, has a rule for second gaps found mid-draft. A second gap is a provision clearly out of step with the rule that wasn't part of the original gap. Claude is told not to fix it silently but to flag it in the memo's reviewer note with this wording: "While redrafting for [GAP-ID], I noticed [other provision] appears to have a related issue with [requirement]. Not included in this redraft. Consider a follow-on gap."